**The Claude API SDK client doesn't attribute Bedrock requests**

The SDK client for the Claude API sends a user profile ID, which attributes a request to an end customer, in the `anthropic-user-profile-id` header. Amazon Bedrock doesn't read that header, so this client shouldn't be used there. If the header is the only place the ID appears, Bedrock leaves the request unattributed, and you can't count on an error to reveal the mistake. Bedrock expects the ID in the request body.